An admin looking for the tools that let Claude change things in Microsoft 365, as opposed to reading or searching, will find them listed in the settings of the Microsoft 365 connector for Claude. The settings group them under the heading "Write/delete tools". Among the entries in that group is a tool with the identifier `outlook_send_mail`.